**Worked Example: Running a Shop with the MyChatBot Connector**

Suppose a shop owner already has a MyChatBot AI sales agent talking to customers and manages it from a Claude chat through the MyChatBot connector. The steps below use capabilities as MyChatBot's Claude marketplace listing describes them.

*Turning on order taking.* The owner wants the agent to complete sales and asks Claude to switch on order taking. With it on, the agent collects what it needs, namely the customer's name, phone and delivery address, and records the order in the conversation instead of handing the customer to a human. The connector's tools include `enable_order_taking` and `disable_order_taking`.

*Checking the week.* Later the owner types, "How did the shop do this week?" The reply covers orders, revenue and the channels that they came from. The owner then reads a customer conversation, views the newest leads and checks what the agent has learned.

*Making a change.* After reading that conversation, the owner decides to adjust the agent's instructions. The change can be rehearsed in a private test chat. It also appears on a before/after card, where the owner approves every change to the instructions before a customer sees it.

The connector's tools that begin with `get` include `get_chat`, `get_chat_messages`, `get_client`, `get_follow_up`, `get_integration`, `get_order_stats` and `get_usage_summary`. Those that begin with `list` are `list_assistants`, `list_channels`, `list_chats` and `list_clients`.